**Comparison: `metadata_only` and `content` on an Anthropic telemetry destination**

An OpenTelemetry destination is an OTLP/HTTP endpoint to which the API delivers spans from the workspaces the destination covers. In the Anthropic Terraform provider (public beta), the `anthropic_beta_telemetry_destination` data source exposes a destination's trace settings in a read-only `traces` block. That block has two String attributes (`content_mode` and `endpoint_url`), one Boolean (`enabled`) and one Number (`max_content_bytes`). Two of them, `content_mode` and `max_content_bytes`, have to be read together.

The `content_mode` attribute states what exported spans contain. The `max_content_bytes` attribute caps the bytes of content in a single exported span, where content covers model prompts, model responses, tool inputs and tool outputs. The mode decides whether that cap is active:

| | `content_mode` is `"metadata_only"` | `content_mode` is `"content"` |
|---|---|---|
| Is the `max_content_bytes` value kept? | Yes | Yes |
| Does the value apply? | Not until the mode is `content` | Yes |

When the cap applies, the API shortens longer content to that size before delivering the span. A `null` value for `max_content_bytes` does not mean that content is unlimited. It means that only the API's maximum applies.

A number in `max_content_bytes` therefore says nothing about the mode by itself. A destination in `metadata_only` mode can report a value that it is holding, and the value takes effect once `content_mode` is `content`.